What a creator values in a piece and what the audience or market values in it do not always match. Bringing such mismatches to the surface and naming them is a skill taught in AI Fluency for Creative Work, a Claude Academy course. It appears in the lesson on the Creative Value Lens, the tool that analyzes creative work by Creative Expression, Human Connection and Distinctiveness.